Live tickers, candles, order-book depth, public trades and the market catalog are five kinds of market data that Claude can read through one plugin in the Claude marketplace on claude.com. A user might, for example, ask Claude for current order-book depth or for public trades. The plugin that supplies these readings is Revolut X, whose tagline is "Manage your crypto portfolio".